Ingrid is an Owner of her company's Claude organization. She wants engineers to begin Claude Code sessions with the same amount of reasoning, but everyone has saved a personal preference, and several repositories carry their own.

She can turn on **Always start with the default model and effort level** at claude.ai/admin-settings/models. With that setting on, any default effort level she sets (effort controls how much Claude reasons) overrides the level in user, project and local settings in Claude Code.

Her level applies to the organization default model only, so it doesn't govern an engineer who runs a different model. It also operates at the settings step of Claude Code's resolution order. The `CLAUDE_CODE_EFFORT_LEVEL` environment variable, a level picked in the session and the `--effort` flag all come earlier and still win.